The `agent` object in the response to a session-create call in Claude Managed Agents (beta) carries two kinds of information when the request used `agent_with_overrides`, the form that replaces agent settings for one session. Its configuration fields show the values after the overrides were applied. Its `id` and `version` fields, however, still point to the base agent, meaning the stored agent that the request referenced. A session whose model was swapped therefore reports the swapped model alongside the original agent's identity, which lets it be traced back to its base.